MCP and the MCP connector are related but separate. MCP, the Model Context Protocol, is an open protocol that standardizes how applications provide context to large language models. The MCP connector is a Claude API feature, available in beta, that lets API users connect to MCP servers directly from the Messages API. It removes the need to build an MCP client, and it supports features such as tool calling.